**Q: My upstream API can only be polled, so I figure push delivery is off the table for my MCP server. Right?**

Push still works. The non-normative SDK guidance in SEP-3415, the MCP Events Extension (created 2026-10-05), describes two patterns for push over `events/stream`.

Poll-driven push is the default. The SDK runs an internal polling loop per push subscription, periodically calls your check function (which finds changes since a cursor), and writes events to the stream. It is the simplest path for servers wrapping poll-only APIs such as Gmail's history endpoint.

Direct emit suits servers with true push sources, such as webhooks, WebSocket listeners or change streams. You call `server.emit()`, and the SDK routes the event to active push streams with matching subscriptions. Emitting enables real-time push and webhook delivery without an internal polling loop.